**Unlinking a user profile ends billing**

Unlinking, in Claude Platform OAuth linked billing (beta), stops billing the customer behind that user profile. That consequence matters when `user_profile_already_linked` arrives with `This user profile already has an active connection`, which means the profile is tied to another Claude organization. The cause could be as simple as the person being signed in to an account that can't approve for the linked organization. Find out whether the customer wants to move to another organization before unlinking anything.